**When MCP starts planning its later releases**

Late January 2027 and late July 2027 are the two planning starts that contributors to the Model Context Protocol (MCP) can note for future specification versions. The January start opens planning for the release due in September 2027, which means it begins before the release targeted for March 30, 2027 is scheduled to ship. The July start opens planning for the release due in March 2028. Both dates come from the 2026-11-16 update of the MCP roadmap, which makes no firm commitments.